Two years of conversations sit behind a bicycle repair chain's parts-lookup assistant. After the company's own encryption key went live on Claude Platform last week, the developer wrote in a status note that all stored data was now under that key. A colleague asked whether this included the older material.

It doesn't. Customer-managed encryption keys (CMEK) on Claude Platform are not retroactive. Data written before the customer's key takes effect remains encrypted with Anthropic's key, and setting up a key does not move it over. The status note should separate data written before the key took effect from covered data, such as message content and files, written afterward.

The colleague also asked about copies. Backups and snapshots need no separate step, because they inherit the key.